# Authenticating Claude Code automation that can't sign in interactively

An automated job that calls Claude Code in non-interactive mode (`-p`) or through the Agent SDK fails when the saved login it relies on has a revoked or expired OAuth token. Where an interactive sign-in is possible, starting `claude` in that same environment, finishing `/login`, and running the job again fixes it. Where it isn't possible, a saved login is the wrong credential, and two alternatives fit: a long-lived token produced by `claude setup-token`, or an API key in `ANTHROPIC_API_KEY`.